A developer on an e-commerce team once shipped a broken build because her homemade benchmark averaged in calls that failed instantly, making the MCP server look faster than ever. She wants a speed check that such failures cannot fool.

The MCP Inspector's latency thresholds, `--load-max-p50`, `--load-max-p95` and `--load-max-p99`, judge only the successful calls of a load run. A run where half the calls fail instantly can't pass on the speed of its failures. If no call succeeded at all, there is no latency to compare and the run fails. `--load-min-throughput` likewise counts only successful calls per second, reported as `okThroughput`. A breach exits `10`.

```bash
mcp-inspector --cli <server> --method tools/call --tool-name search \
  --tool-arg query=mcp --load --load-duration 30 \
  --load-max-p95 200 --load-min-throughput 50
```

To limit the failures themselves, she can add `--load-max-error-rate`.